**Can one user profile be linked to two Anthropic organizations?**

*A customer linked their Claude API user profile to the wrong org. I sent another Verification Portal link, assuming it would add or overwrite, and they got an error.*

A user profile links to exactly one Anthropic organization. When it's already tied to another, the Verification Portal says **This partner profile is already linked to a different organization** and doesn't link it.

Moving the profile takes two steps. First, an admin or owner of the organization it's currently linked to unlinks it under **Linked accounts** in the portal. After that, you create a new enrollment link and send it to the end customer.